A freelance security consultant, Ingrid, is trimming unused exposed code from a client's VPN software. She wonders what happens if the work stumbles on a real exploitable flaw, and who tells the vendor. The Default Attack Surface Reduction stage of the attack-surface-analysis skill in the Claude Security plugin for Claude Code is not a bug-hunting stage, and it treats vulnerabilities found along the way as a byproduct. It does have a rule for them. If a likely vulnerability turns up mid-audit, Claude is told to do three things: flag it immediately, treat the details as sensitive, and leave all reporting to the user. That last instruction explicitly includes coordinated disclosure. This is one of the stage's listed reasons to pause and ask the user, so the decision about notifying the vendor stays with Ingrid.